QuickBooks, when connected to the business-pulse skill in Anthropic's Small Business plugin, supplies five metrics. Cash or bank balance comes from `cash_flow_quickbooks_account`, with a delta against the prior week if one is available. Month-to-date revenue, current month versus prior month, comes from `profit_loss_quickbooks_account`. The QuickBooks invoice list provides the other three: outstanding receivables (open or unpaid invoices), accounts receivable aging grouped by days since due into 0–30, 31–60 and 61+, and invoices more than 30 days past due, each named with customer, amount and days overdue.